**Q: My friends on other plans got Opus 5.6 in Claude Code, but my Enterprise account at work doesn't offer it. Why not?**

Enterprise had its own rollout. In Claude Code 2.1.354 (December 21, 2026), Claude Opus 5.6 and Claude Sonnet 5.6 were off at first on Enterprise plans, and an admin could turn them on. Ask your admin whether that has been done.

Once the admin enabled them, the `opus` and `sonnet` model names used the 5.6 models, and so did any Opus 5.5 or Sonnet 5.5 picks that people had saved. The Enterprise default was handled separately: that release set it to stay on Opus 5.5 until January 5, 2027.